**Viewing or changing Cisco/Polycom room account settings**

An integration that retrieves the account setting for Cisco/Polycom rooms in Zoom calls "Get Cisco/Polycom Room Account Setting", which is mapped to `crc:read:rooms_account_settings:admin` or `crc:read:rooms_account_settings:master`. Changing that setting goes through "Update Cisco/Polycom Room Account Setting", mapped to `crc:update:rooms_account_settings:admin` or `crc:update:rooms_account_settings:master`. These two endpoints make up the Account group of the Conference Room Connector (CRC) tables in the Zoom plugin's granular scopes reference.